**How the "isn't set up for Claude Tag yet" reply varies by sender**

The Claude Tag reply "This workspace isn't set up for Claude Tag yet" changes according to who sent the mention or direct message in Slack. One form continues "A workspace admin can run `@Claude connect`, or set it up here" and carries a settings link. Someone who isn't a Slack workspace admin gets another form: it tells them to ask a Slack workspace admin to run `@Claude connect`, and it leaves the settings link out.